**How far back does history go in Anthropic's Usage and Cost Analytics API? I'm backfilling a warehouse and want everything.**

Two limits apply to `starting_at`, which this beta API requires on every request: it must fall on or after 2026-01-01, and it must lie within the last 456 days. Whichever of the two is more recent is your effective floor.

For anything older, turn to the legacy Admin API reports, which have no earliest date:

- `GET /v1/organizations/usage_report/messages`
- `GET /v1/organizations/cost_report`

Availability depends on your platform. Only Claude Console organizations have both. Claude Models on Google Cloud (Anthropic managed) has the usage report alone, and Claude Platform on AWS has neither. The legacy reports aren't in the SDKs, so call them with raw HTTP.